**New here. I want my Claude Tag credential to cover the whole API. Is `path_prefixes: ["/"]` the way?**

No, the API refuses `/` on its own. To match every path, use an empty list. In the Claude Tag API (beta, Claude Enterprise organizations only), a credential with an empty `path_prefixes` applies to every path on its allowed hosts. These two values end up the same, because JSON `null` is stored as an empty list:

```json
{"path_prefixes": []}
```

```json
{"path_prefixes": null}
```

When adding a credential, you can also omit the field, since it defaults to every path. Emptying the list on an existing, narrower credential widens its matches, so that update must include the secret.